Someone whose Claude-made reports and HTML pages feel like generic first drafts can describe the fix in a chat message. The message states the goal, lists the triggers (presentations, spreadsheets, HTML artifacts, PDFs, anything visual), spells out the frameworks, standards and processes to adhere to, and asks for specific reference files such as a reference library and a design philosophy. From that description Claude builds a Skill, a reusable package of instructions, provided that code execution and file creation is enabled.